**Field reference: the HubSpot call activity written by crm-autopilot**

The crm-autopilot skill belongs to Anthropic's small-business plugin. Its log-call example shows how a finished calendar meeting becomes a call activity, the HubSpot record of a call. The values below come from the example's made-up scenario.

| Property | What it holds | Sample value |
|---|---|---|
| `hs_call_title` | The meeting title | Acme — technical deep dive |
| `hs_call_body` | The body text of the call | "Meeting held; notes to be added." |
| `hs_call_duration` | The length of the call | 30 min |
| `hs_timestamp` | The meeting time | 10:00am today |

**Body text.** The sample calendar event carries no description, so `hs_call_body` receives the placeholder shown in the table. The skill tells the user that this text is a placeholder, so they know to add their own notes if they want them on the deal timeline.

**Contact associations.** One activity is linked to several contacts at once. In the sample these are Sarah Lin, who already existed in HubSpot, and Ben Rivera, whose record was created during the same run.

**Deal association.** The deal is found through the attendee who is already a contact. Sarah has only one open deal, Acme Q2 Expansion, which leaves no ambiguity about the match. The call activity is written on that deal and associated with it.